# Cutover plan: retiring the API key of a classification worker

This plan moves a Linux worker from a workspace API key to Workload Identity Federation (WIF), in which the Claude SDK exchanges an identity provider's JWT for a short-lived token.

**Step 1: pick the scope.** A `workspace:developer` rule in the same workspace would reproduce the key's access. This worker only calls Claude and manages no Files, Skills, or other resources, so the plan uses `workspace:inference`, the scope meant for that case.

**Step 2: write the profile.** A profile is a named configuration file. Save it as `configs/worker.json` under the configuration directory. That directory is `~/.config/anthropic` on Linux and macOS (`%APPDATA%\Anthropic` on Windows) unless `$ANTHROPIC_CONFIG_DIR` names another location.

```json
{
  "version": "1.0",
  "authentication": {
    "type": "oidc_federation",
    "federation_rule_id": "fdrl_...",
    "service_account_id": "svac_...",
    "identity_token": {
      "source": "file",
      "path": "/var/run/secrets/anthropic.com/token"
    }
  },
  "organization_id": "00000000-0000-0000-0000-000000000000",
  "workspace_id": "wrkspc_...",
  "base_url": "https://api.anthropic.com"
}
```

If the token path varies by host, drop the `identity_token` object. The SDK then takes the JWT from `ANTHROPIC_IDENTITY_TOKEN_FILE` or `ANTHROPIC_IDENTITY_TOKEN`.

**Step 3: select the profile and remove the key.** The file name makes the profile's name `worker`.

```bash
export ANTHROPIC_PROFILE=worker
unset ANTHROPIC_API_KEY
```

Running `ant profile activate worker` is the other way to select it, and that command writes the one-line `<config_dir>/active_config` file. The `unset` line matters because `ANTHROPIC_API_KEY` overrides federation entirely. Unset the variable rather than blanking it, since an empty string can still occupy its slot in the credential order.